A developer building a Windows kiosk for a museum wants to draw live video on screen himself and needs to know where each pixel's brightness and color values sit in memory. In an I420 frame, the Y (brightness) plane is full resolution, while the U and V (color) planes are each (width/2) × (height/2). The partner-built Zoom plugin in anthropics/knowledge-work-plugins handles this in its Zoom Video SDK example function `ConvertYUV420ToRGB(YUVRawDataI420* data, unsigned char* rgbBuffer)`, written for real-time display. For pixel (x, y), the Y index is `y * width + x`, and U and V share the index `(y / 2) * (width / 2) + (x / 2)`. The buffers are `char*`, and each value is cast to `unsigned char` before use:

```cpp
int yIndex = y * width + x;
int uvIndex = (y / 2) * (width / 2) + (x / 2);
int Y = (unsigned char)yBuffer[yIndex];
int U = (unsigned char)uBuffer[uvIndex];
int V = (unsigned char)vBuffer[uvIndex];
```